**Why Windows hosts can't run memory stores in self-hosted sandboxes**

A Windows machine is not a supported host for mounting memory stores in a self-hosted Claude Managed Agents sandbox (beta on the Claude API). The host has to provide a POSIX filesystem. Windows is excluded because of how your worker, the process that materializes and syncs the stores, accesses memory files: it needs `O_NOFOLLOW` to open them.